**`connect()`, `query()` and `disconnect()` on `ClaudeSDKClient`**

`connect(prompt)` opens the connection to Claude for a Python Agent SDK `ClaudeSDKClient`, optionally with an initial prompt or message stream. `query(prompt, session_id)` sends a new request in streaming mode; its prompt is a string or an async iterable of dicts, and `session_id` defaults to `"default"`. `disconnect()` ends the connection to Claude.

```python
async def connect(self, prompt: str | AsyncIterable[dict] | None = None) -> None
async def query(self, prompt: str | AsyncIterable[dict], session_id: str = "default") -> None
async def disconnect(self) -> None
```